A researcher who has added the Bio Research plugin to Claude may want to see which tools it offers before beginning any work. With 10 MCP (Model Context Protocol) server integrations and 6 analysis skills in the package, a command exists for viewing the available tools and getting oriented. That command is:

```
/start
```